A customer-support bot asks the Claude API to trim long conversations automatically. Its developer compares her stored message list before and after each request, sees no difference, and cannot tell whether anything was removed.

The stored list will not change, because context editing (beta, header `context-management-2025-06-27`) runs on the server before the prompt reaches Claude, and the application keeps its full, unmodified history. The evidence is in the response. Its `context_management` field contains an `applied_edits` array showing which edits were applied to the request. Each entry names the strategy in `type` and gives statistics about the cleared content and input tokens:

```json
{
  "context_management": {
    "applied_edits": [
      {
        "type": "clear_tool_uses_20250919",
        "cleared_tool_uses": 8,
        "cleared_input_tokens": 50000
      }
    ]
  }
}
```

This excerpt tells her that tool result clearing ran, clearing 8 tool uses and 50,000 input tokens. Logging `context_management.applied_edits` per request replaces her history comparison.